**Deploying a `us.` model ID when the region is not in the code**

Changing a model ID to `us.anthropic.claude-opus-4-6-v1` in a C# or Ruby service calls for a look at the deployment environment, because the regional prefix has to cover the AWS region receiving the request on Amazon Bedrock's `bedrock-runtime` endpoint. A C# client created through `AnthropicBedrockCredentialsHelper.FromEnv()` and a Ruby client created by a bare `Anthropic::BedrockClient.new` both read that region from outside the program. The variable they resolve it from is `AWS_REGION`.

```bash
export AWS_REGION=us-west-2
```